What an external provider claims happened with a payment is one thing, and evidence observed independently is another. Keeping them apart is a stated property of OnChainDiligence, the evidence and reconciliation infrastructure for autonomous-agent payments listed in the Claude marketplace. In the listing's words, "Provider claims and independently observed evidence remain explicitly separated."